**Q: Minimal audio setup sequence for the Zoom Windows Meeting SDK, including error checks?**

The Zoom plugin's example gets the audio controller from the meeting service with `meetingService->GetMeetingAudioController()`. If that pointer is null, it prints an error and returns. Next it registers the app's listener, a subclass of `IMeetingAudioCtrlEvent`, through `audioCtrl->SetEvent(new AudioEventListener())`. Finally it connects to VoIP with `audioCtrl->JoinVoip()` and compares the returned `SDKError` with `SDKERR_SUCCESS`.

```cpp
IMeetingAudioController* audioCtrl = meetingService->GetMeetingAudioController();
if (!audioCtrl) {
    std::cerr << "Failed to get audio controller" << std::endl;
    return;
}

audioCtrl->SetEvent(new AudioEventListener());

SDKError err = audioCtrl->JoinVoip();
if (err == SDKERR_SUCCESS) {
    std::cout << "[AUDIO] Joined VoIP successfully" << std::endl;
}
```